"AI Fluency for creative work" on Claude Academy was written and developed by Anthropic together with two academic partners. One is Professor Rick Dakan of Ringling College of Art and Design, and the other is Professor Joseph Feller of University College Cork. Dakan and Feller are the creators of the AI Fluency Framework, on which the course is based.